The general counsel of a mid-sized manufacturer gets asked by her CFO, in a hallway, how exposed the company is across its lawsuits. She oversees many matters, most handled by outside firms, and has no single picture of them.

The portfolio-status skill, run as `/portfolio-status`, builds that picture. It belongs to the litigation-legal plugin in Anthropic's claude-for-legal GitHub repository, a plugin for in-house counsel who manage a portfolio of matters. One run rolls the portfolio up along six lines: risk distribution, upcoming deadlines, stale matters, materiality totals, stage distribution and flagged anomalies. She can see how many matters sit in each risk band, what falls due soon, which matters have gone without an update, how much is reserved or disclosed, where each case stands procedurally, and which entries tripped a check. Like every output of the plugin, the rollup is a draft for attorney review.